**What a Claude Approvals `repo/` classifier run can read**

A `repo/` classifier, the custom kind in Claude Approvals (public beta on Team and Enterprise plans), answers a question about a pull request. Its run can read the pull request's title, description, labels, author, commit messages, changed files, diff, approvals, and required reviewers. It can also read the classifier's earlier runs, your policy files, and the files under `.claude/classifiers/`. When `findings` is listed under `tools` in the classifier's `def.yml`, the run reads parts of the review threads too.